`RequestOptions::with()` and `$client->request(...)` are the Anthropic PHP SDK's two routes to undocumented parts of the Claude API. The first adds undocumented parameters to a request on any endpoint through `extraQueryParams`, `extraBodyParams` and `extraHeaders`. The second calls an undocumented endpoint and keeps authentication, retries and other client features. The first route looks like this:

```php
use Anthropic\RequestOptions;

$message = $client->messages->create(
    maxTokens: 1024,
    messages: [['role' => 'user', 'content' => 'Hello, Claude']],
    model: 'claude-opus-5-6',
    requestOptions: RequestOptions::with(
        extraQueryParams: ['my_query_parameter' => 'value'],
        extraBodyParams: ['my_body_parameter' => 'value'],
        extraHeaders: ['my-header' => 'value'],
    ),
);
```